`CLAUDE_CODE_GOAL_CHECKIN_MINUTES` set to `0` opts out of a check-in that Claude Code 2.1.234 (August 17, 2026) added to the `/goal` command. From that version, when background tasks kept a goal waiting for 30 minutes or more, Claude Code had Claude check in on those tasks where it used to wait indefinitely. The opt-out looks like this:

```
CLAUDE_CODE_GOAL_CHECKIN_MINUTES=0
```